**Pulling the essentials out of long agreements**

An independent record label has inherited boxes of scanned licensing agreements from a catalog it acquired. Before anyone can negotiate, staff need to know the parties, territories and end dates in each one. A contractor tried searching the text for words like "term" and "expires", which returned hundreds of useless hits.

For this kind of work, Claude Platform provides the legal summarization use-case guide. It explains how to summarize legal documents with Claude, with two stated goals: extracting key information and expediting research. The label wants exactly those results, namely the important details from each agreement and a faster way through the whole pile.

The contractor's next step is to follow the production guide at https://platform.claude.com/docs/en/about-claude/use-case-guides/legal-summarization in place of extending the keyword search.